**Q: I'm new to Claude Managed Agents. One of my MCP server's calls takes a few hours, and I assumed my agent would just sit there frozen until it returns. Is that right?**

Not if the call runs as an MCP Task. Anthropic announced in beta on December 9, 2026 that an MCP server in Claude Managed Agents can run a long call as an MCP Task, which is a background job lasting up to 24 hours. While that job runs, your agent keeps working and keeps replying to your messages. A call of a few hours fits inside the 24-hour limit. The server has to support the MCP Tasks extension and protocol version 2026-07-28, and you need async tools turned on for the session.